To shorten a non-lawyer's conversation with a trademark attorney, a single page can set out six things: the proposed mark, its goods/services and classes, any knockout issues (intrinsic bars to the mark), any similar marks that surfaced, what was and wasn't searched, and three questions to put to the attorney. Claude is instructed to generate this 1-page summary for non-lawyer users by the `clearance` skill, a first-pass trademark clearance triage in the ip-legal plugin of Anthropic's claude-for-legal repository.